**I'm writing an MCP server and assumed I could set `includeContext` to any value once the client supports sampling. Is that right?**

That assumption is wrong for Model Context Protocol (MCP) version 2026-07-28. Context inclusion through the `includeContext` parameter has its own declaration inside the `sampling` field of `ClientCapabilities`, the object describing what a client supports:

```json
{
  "sampling": {
    "context": {}
  }
}
```

When the client hasn't declared `sampling.context`, your server SHOULD use only `includeContext: "none"` or leave the parameter out. A bare `{ "sampling": {} }` falls into that case.

Context inclusion support is marked deprecated, and the `sampling` capability as a whole is deprecated as of 2026-07-28 (SEP-2577), remaining in the specification for at least twelve months.